Usage data, Slack messages, meeting transcripts and product interactions each hold part of what an account manager needs to know about a customer. To work across all of them, one YC startup assigned every data type its own dedicated Claude sub-agent, an expert in understanding that kind of data, and put those sub-agents behind both user chat and customer automations. That startup is Ambral (YC W25), and the system is its core research engine, which Jack Stettner built on the Claude Agent SDK, according to Anthropic's November 17, 2025 article.